Fewer meetings and faster handling of routine business were two of the goals behind the way Model Context Protocol (MCP) groups reach decisions. The method picked to meet them is lazy consensus, which SEP-2149 (MCP Group Governance and Charter Template, created 2025-01-15, Final status) made the default. The efficiency argument applies to routine matters; the same SEP sets voting aside for decisions that are contested or high-impact.